An architect planning a back-office assistant for a cosmetics brand has not settled where it will run, and he wants the data analysis feature to survive that decision. The merchant agent in anthropics/commerce-agents offers two ways for its analysis delegate to work, with different reach.

The `analysis_use_code_execution` option mounts the hosted sandbox and works on the Anthropic API only, which includes a Foundry deployment hosted on Anthropic. The query method, in which the backend implements `MerchantBackend.execute_analysis_query` to run SQL, works everywhere; `docs/deployment.md` is the reference. The query method is therefore the one that keeps his options open.

If he picks the Agent SDK runtime, the same analysis contract takes the form of a subagent whose tools are exactly the read tools, built by `build_analysis_agent` in `merchant_agent_sdk/agent.py`.